Structured outputs work with seven Claude 5.x models from the Opus, Sonnet and Haiku families. The feature is stable on Claude Platform and makes the model's response follow a JSON schema provided in the request. Supported IDs in these families:

- Opus: `claude-opus-5`, `claude-opus-5-5`, `claude-opus-5-6`
- Sonnet: `claude-sonnet-5`, `claude-sonnet-5-5`, `claude-sonnet-5-6`
- Haiku: `claude-haiku-5-5`